**We send the same long contract to the Claude API on every call. Is there a way to stop paying full price for it each time?**

Yes, use prompt caching. It reuses portions of a prompt that the Claude API has already processed, such as a large system prompt, a document or conversation history. Later calls read that content from the cache at a fraction of the standard input price, which lowers both cost and latency.

Two charges are involved. A cache write is billed when the content is first stored. A cache read, also called a hit, is billed when a later request retrieves it. Both are priced as multiples of the model's base input price, and the read multiplier differs by model, so check the figure for the model you call.